`TRANSCRIPT`, `CC` and `SUMMARY` are the three transcript-related file types in Zoom's Cloud Recording API, according to the AI Companion Integration guide in the Zoom plugin for Claude. `TRANSCRIPT` holds the full meeting transcript and comes as VTT or JSON. `CC` contains closed captions and comes as VTT. `SUMMARY` is the AI-generated summary, delivered as JSON.